**How agent tokens identify a caller**

An agent token accompanies an agent's MCP calls from a self-hosted Claude Managed Agents server. It is signed and short-lived, and it lets the receiving side verify which agent is calling. The feature is optional and exclusive to self-hosting. Your server is its own token issuer, and signing a token for each agent takes the place of the workload authorization grants that Anthropic signs, which aren't available there.